`id` and `rate_limit_id` are two field names for one identifier in Claude's Rate Limits API (Admin API). The organization rate limits endpoint reports it as each entry's `id`, and the workspace list endpoint, `/v1/organizations/workspaces/{workspace_id}/rate_limits`, reports it as `rate_limit_id`. A value such as `rlt_016qriyigbdebqkzhMujdHkX` taken from either place works in the path of a workspace update. Organizations don't share these IDs, so each managed organization needs its own lookup. Workspace updates are unavailable on Claude Platform on AWS.